Pub-quiz packs from a trivia company are assembled by one agent, which uses a separate question-writer agent for each round. The developer updates the question writer to drop trick questions, tests it alone with success, and still finds trick questions in new packs.

The assembling agent on Claude Managed Agents (beta) lists the writer in `workflows.predefined_agents`, and a listed agent stays at its listed version. Calling `agents.update()` on the writer made a new version of the writer, but it did not touch that list. The same holds for `subagents.predefined_agents`.

A second update fixes it: call `agents.update()` on the assembling agent and send the list again, naming either the writer's new version or no version. Until then the old listed version stays in use. Sessions created before the update keep the version they started with, so check the result in a new session.